An engineer on an insurer's internal tools team has been asked to try out automated review of advance-approval requests this week. She needs to know how to get it running and what she may point it at.

The Prior Authorization Review Skill, a Claude Code skill, ships inside Anthropic's Claude for Healthcare plugin. Two commands install it, in this order:

```
/plugin marketplace add anthropics/healthcare
/plugin install healthcare@healthcare
```

The first adds the marketplace, and the second installs the plugin. Its limits shape her trial: the plugin is experimental, under active development, and provided as-is for evaluation against test/sandbox systems. It is not validated for clinical use and is not a medical device. It should not drive patient-care or coverage decisions without qualified human review, so her evaluation belongs on a test system.